**Questions engineers ask about the lead, fetcher and writer agents (Claude Managed Agents, beta)**

One recommended design for an agent that reads untrusted text and also changes things divides the job among three agents in a single multiagent session.

*Which of the three does the session actually run?*
The lead. It receives your message and the replies of the other two, and it hands each of them a task. It has no built-in tools. It knows its helpers because the `predefined_agents` list of its `subagents` names the fetcher and the writer. That list is `predefinedAgents` in Java and PHP, and `PredefinedAgents` under `Subagents` in C# and Go.

*What may the fetcher hold?*
Exactly two tools, `web_fetch` and `web_search`, and each needs an `allowed_domains` list. Its system prompt should specify a format for the short results it returns.

*Is the fetcher read-only, then?*
Not entirely. Part of what it reads can leave in requests to the sites on its `web_fetch` list, or in queries to the search provider.

*The writer has no web tools, so can its tools run unchecked?*
No. The fetcher's results derive from untrusted pages, and the lead can forward that text in a task. The writer's tools for writing files, running commands and changing records should keep the `auto` or `always_ask` permission policy. With `always_ask`, a person approves each call.

*Does each agent get its own files and credentials?*
No. The sandbox, the files in it and the vault credentials are common to every agent in the session, and only tools and conversations are kept apart. Stronger separation takes two sessions, each with its own environment and vault, with your application carrying nothing between them except fixed fields such as an order ID.